The `rivet-sdk` skill in the Zoom plugin for Claude treats Zoom Rivet, a Node.js framework that bundles Zoom auth handling, webhook receivers and typed API wrappers, as recommended for faster server-side scaffolding but not mandatory. Its routing guardrail instructs Claude to confirm the user's preference at the start of planning with this question: "Do you want Rivet SDK, or direct OAuth + REST without Rivet?" The plugin is partner-built and kept in anthropics/knowledge-work-plugins.